# Design note: resource-named IDs in the Anthropic PHP SDK

**Context.** Several December 2026 releases of the Anthropic PHP SDK moved away from the generic field `id` and toward resource-named IDs, which are fields whose name says what they identify, such as `skill_id`.

**Delete responses.** The change came in three steps. Version 1.21.0 (2026-12-14) added `skill_id`, `message_batch_id` and similar fields to delete responses and deprecated their `id`. Version 1.23.0 (2026-12-18) applied the pattern to Claude Tag delete responses, and 1.24.0 (2026-12-21) covered more delete responses.

**Webhooks.** Event data followed the same pattern in 1.21.0: named resource IDs such as `session_id` were added, and `data.id` was deprecated.

**The case that went further.** Telemetry destinations did more than deprecate the field. Version 1.21.0 added `telemetry_destination_id` to their delete response and deprecated `id`. As of 1.22.0 (2026-12-16), the API's response to a delete has `telemetry_destination_id` instead of `id`. That release added telemetry destinations outside beta and aligned the beta resource with the generally available API: the fields became the same, the deprecated ones were removed, and no beta value was sent by default. It also relocated `last_error`, `last_error_at` and `last_success_at` from `delivery_health` to `delivery_health.traces`.

**Decision.** New code reads the named field wherever one exists. Existing code is fixed in this order:

1. Telemetry destination deletes, where `id` has been replaced.
2. Webhook handlers that read `data.id`.
3. Other delete calls, including skills, message batches and Claude Tag, where `id` is deprecated.